Estimate the work first, then multiply: a repository scan expected to take two hours might be given six. That follows the sizing rule for Claude Managed Agents (beta) dynamic workflow runs, which is a few times the expected duration while staying below 24 hours. Twenty-four hours is what a run gets by default, and the agent can pick something shorter if its system prompt says so:

```text
Give the run a six-hour time limit.
```

The value being set by that sentence is the run's lifetime.